**Q: Suspect the prompt text is what's slowing my Claude API app. Is there a tool that spots dead weight in a prompt?**

Yes: `/claude-api prompt-audit`. It reviews the prompt text itself, and it's the tool to use when that text is the lever for latency, meaning the thing you would change to shorten the wait.

The audit works from pattern tables and a keep list. Together they are the reference for finding three kinds of problem: instructions that are dated, instructions that are repeated, and instructions that contradict each other. When you ask `/claude-api latency-optimize` whether a prompt can be shorter, it first explains what the prompt holds, what could go and which part of the wait a shorter prompt moves. It then folds in the audit's findings: where the issue is, which pattern matched, and the suggested edit.